**When does a plugin get a security scan?**

A security scan of a plugin happens after you submit it to Anthropic's directory, and the plugin's files are checked again at that same stage. Two other checks come earlier. In the developer portal (claude.ai/directory/manage), the **Validate** button runs all validation checks. On your own machine, syntax and schema errors are caught by Claude Code's `claude plugin validate`. Together these are the three points at which a plugin is checked before listing.